The clinical-trial-protocol-skill in anthropics/life-sciences defines its final output by mode. In Research Only Mode, it tells Claude to display the location of the research summary and offer to continue with the full protocol. In Full Protocol Mode, Claude is to congratulate the user and display the protocol's location along with next steps. The final-output instructions also tell Claude to remind the user of the skill's disclaimers.